An engineer at a shipping-logistics startup has to quote finance a price for a route-analysis job on Claude Fable 5.2: 3 million tokens sent with no caching and 1 million tokens generated. On the Claude API, Claude Fable 5.2 costs $8 / MTok (per million tokens, in USD) for base input and $40 / MTok for output. The job comes to $24 plus $40, or $64.

If the job later reuses a prompt prefix through the prompt cache, three more rates apply. A write to the 5-minute cache is $10 / MTok, a write to the 1-hour cache is $16 / MTok, and a cache hit, which reads the prefix back, is $0.20 / MTok. Claude Mythos 5.2, a limited-availability model, has the same five prices as Claude Fable 5.2.